**Eclipse JDT.LS: repository and related extension**

Eclipse JDT.LS is the Java language server behind the jdtls-lsp plugin for Claude Code. According to the plugin's README, the server's GitHub repository is `eclipse-jdtls/eclipse.jdt.ls`, at https://github.com/eclipse-jdtls/eclipse.jdt.ls. The same README points to the VSCode Java Extension, `redhat-developer/vscode-java`, at https://github.com/redhat-developer/vscode-java, and notes that this extension uses JDT.LS too.